`content`, in a mid-conversation `role: "system"` message of the Claude Messages API, accepts `tool_addition` and `tool_removal` blocks either alone or alongside `text` blocks. This is part of mid-conversation tool changes, a beta enabled by a beta header. Every tool block has a `tool` field. That field holds a reference of type `tool_reference`, `mcp_tool_reference` or `mcp_toolset_reference`, except when the tool is being defined in the message itself. A message with one block and no text looks like this:

```json
{
  "role": "system",
  "content": [
    {
      "type": "tool_removal",
      "tool": {"type": "tool_reference", "name": "get_weather"}
    }
  ]
}
```